Eight skills divide up the work of analyzing and updating online stores from Claude through Windsor.ai. Setup falls to `ecommerce-get-started`, cross-platform reporting to `ecommerce-insights`, and confirmed changes to `ecommerce-manage`. Individual platforms are served by `shopify`, `woocommerce`, `amazon-seller-central`, `google-merchant-center` and `klaviyo`. Together they form the skill set of Windsor.ai for E-commerce, a Claude marketplace plugin.